A smaller active context is a goal in its own right for long exchanges on the Claude API, since the quality of responses declines as a conversation keeps growing. Avoiding the context window limit is only part of the reason to shorten history. Replacing older content with a concise summary serves this second goal too, and that replacement is what Claude Platform calls compaction, including its automatic beta form, threshold compaction.